Questions to Claude about data handling need to be answered from the document that actually governs the user's plan. For someone whose access comes through a Team or Enterprise plan, the administrator is the person to ask about which document that is, and the check comes before the chat. There are two possibilities: the institution has its own agreement, or the plan falls under Anthropic's Commercial Terms and Data Processing Addendum.